A handler tested only against refused turns can fail on the first ordinary one in Claude Managed Agents. Turns with no refusal always carry `null` in `stop_details`, so reading `.type` from it directly throws in JavaScript. Treating that `null` as "not refused" would be a second mistake, since `stop_reason.type` may be the only field that says `refusal`. This function avoids both problems:

```javascript
function refused(stop_reason, stop_details) {
  if (stop_details !== null && stop_details.type === "refusal") return true;
  return stop_reason.type === "refusal";
}
```